Every time Kofi tweaks a chart in his team's version of the email agent demo (`anthropics/claude-agent-sdk-demos`), he restarts everything to see the edit. He also keeps a hand-written list of the available views, which drifts out of date as colleagues add files.

The email agent's UI State and Components Specification assigns both jobs to the `ComponentManager` class. A component template is the `config` that each component file exports. Two TypeScript methods apply:

```typescript
loadAllComponents(): Promise<ComponentTemplate[]>;
watchComponents(onChange: (components: ComponentTemplate[]) => void): void;
```

`loadAllComponents()` loads all component templates and resolves to the array, which takes the place of Kofi's manual list. `watchComponents(onChange)` provides hot reload on file changes, and the callback he passes receives the `ComponentTemplate[]` list, so his code can refresh what it knows about the components after an edit.